**I'm wiring Approve and Reject buttons into our dashboard for paused tool calls in Claude Managed Agents. What should a click send, and which ID do I attach?**

Each click should post a `user.tool_confirmation` event. Set `tool_use_id` to the `id` of the paused event, the one with `"evaluated_permission": "ask"`. Set `result` to `allow` for Approve or `deny` for Reject. This is the Reject case:

```bash
curl -X POST https://api.anthropic.com/v1/sessions/$SESSION_ID/events \
  -H "Content-Type: application/json" \
  -H "x-api-key: $ANTHROPIC_API_KEY" \
  -H "anthropic-version: 2026-10-21" \
  -H "anthropic-beta: managed-agents-2026-04-01" \
  -d '{
    "events": [
      {
        "type": "user.tool_confirmation",
        "tool_use_id": "sevt_abc123",
        "result": "deny"
      }
    ]
  }'
```

A person's click is a valid way to decide, and so is a rule that you write yourself. For unattended runs, answer `deny`, and never answer `allow` to every paused call. Managed Agents is a beta, hence the last header.